Board members of a community theater like to open the annual budget in a spreadsheet and check how the totals are calculated. The volunteer treasurer, who has an AI agent help with the budget, worries that whatever comes out will be flat numbers with no formulas behind them. She also wants the budget kept in versions as it is revised through the season.

According to its Claude marketplace listing, the Layerz: Financial Models plugin covers both points. Financial models built with it are versioned, and they are exported to standard Excel with live formulas. The plugin has an agent build budgets, forecasts, business plans and cash flow plans as models of items, formulas, dependencies and scenarios. On the listing's description, the treasurer's exported budget would reach the board as an ordinary Excel file whose formulas remain live.